**Getting identical verdicts for identical content**

Asking a model for a verdict in a prompt can give the same content different results on different runs. The Claude Cookbook content moderation pipeline avoids this by leaving the decision to code that makes no model call and does no I/O. Its result depends only on (rules, fields, context), which makes it a pure function that a compliance team can cover with unit tests. That code is the rule engine, roughly 200 lines of Python in `engine.py`.